A customer success manager gets an urgent message from a client asking for the product to be tailored. Before promising a date, he needs to know whether engineers must build anything at all.

Valence faced this question, as reported in the Claude Tag guide for startups (November 13, 2026). Valence works with the world's largest employers through Nadia, an AI coach, and uses Claude Tag, which puts Claude in a Slack channel where teammates assign and steer tasks.

When a client urgently asked for a customization, Claude checked the code. Working with an engineer, it confirmed that the customization could ship with no code change. In under an hour, a teammate had a solution ready for the client.

The work was shared: Claude and the engineer established that no new code was needed, and the teammate prepared what the client received.